**Q: What special data handling can a customer ask for with Claude in Microsoft Foundry?**

Two arrangements can be requested.

The first is Legacy zero data retention, shortened to Legacy ZDR. It is open to eligible customers, who have to ask for it, and Anthropic must approve the request.

The second is HIPAA readiness, meant for organizations that handle protected health information (PHI). Claude in Microsoft Foundry counts as an eligible service when you meet the requirements.

Anthropic's page "Data handling on Claude in Microsoft Foundry" gives the requirements and says whom to ask. Anyone with data retention or HIPAA requirements should read it before sending data.